**What units do custom model rates use in the Claude apps gateway config? Per token? Per thousand?**

They are USD per million tokens. Custom rates go in `pricing.overrides`, an optional field in `gateway.yaml` that holds a list of rows. Each row has the shape `{upstream, model, input, output, cache_read, cache_write_5m, cache_write_1h}`: the first two keys identify the upstream and the model, and the other five are rates.

Every rate must be greater than 0 and at most 10000, so you can't enter a zero to make a token type free. On Claude Code versions before v2.1.334, write the legacy `cache_write` key in place of the two cache write keys. The `pricing` block itself requires v2.1.227 or later on the gateway server.